Resources, templates and playbooks are available to Anthropic's existing partners behind a login. The audience for this material is organizations that already work with Anthropic, and the invitation on claude.com/partners reads: "Already working with Anthropic? Log in to access resources, templates and playbooks." The place where these partners sign in is the Claude Partner Portal.